**Scripting Claude Code with Vertex AI for CI, no wizard. First step?**

Enable Google Cloud's Agent Platform API in your GCP project. Agent Platform is the current name for Vertex AI, and turning on its API is step one of Claude Code's manual setup, which configures it through environment variables in place of the login wizard.

Run these two `gcloud` commands, replacing `YOUR-PROJECT-ID` with your GCP project ID:

```bash
# Set your project ID
gcloud config set project YOUR-PROJECT-ID

# Enable Agent Platform API
gcloud services enable aiplatform.googleapis.com
```

The first command sets the project, and the second enables the `aiplatform.googleapis.com` service. You need the Google Cloud SDK (`gcloud`) installed and configured, plus a GCP account with billing enabled. Requesting access to Claude models in the Model Garden comes next.